Revalidata Contracts is a plugin listed in the Claude marketplace at claude.com/marketplace/plugins/prism-mcp. Its subtitle is "Revalidata – Contract Deadline Reader", and the listing opens with the line "Give your AI agent a contract reader." By Revalidata's description, the plugin reads contracts and lists the deadlines and critical dates that it finds in them. The address of the page ends in `prism-mcp`, not in the Revalidata name.